**Choosing a devtools recipe for the Claude Office add-in on Windows**

There is no single way to open browser devtools on the Claude Office add-in under Windows, because the method depends on which engine Office embeds to display it. Two questions narrow it down: is this current Microsoft 365 on Windows 10 or 11, and is the WebView2 runtime present? If so, the debug command in Anthropic's `claude-for-msft-365-install` plugin says the engine is Chromium, which it calls the common case. An older perpetual Office or a missing runtime may instead mean IE11/Trident.